Files and GitHub repositories can appear side by side when the Claude API lists a Managed Agents session's resources. The `type` field tells them apart, with the values `file` and `github_repository`. In the documented example, either kind also carries a `sesrsc_`-prefixed `id`, a `mount_path`, a `created_at` timestamp and an `updated_at` timestamp. Both entries sit in the same `data` array returned by the beta List Session Resources endpoint, `GET /v1/sessions/{session_id}/resources`.